An inventory row marked UNKNOWN at `encoder.py:227`, confirmed by skeptic review, exposed a gap in the port of toml 0.10.2 to TypeScript: `decoder.py` builds its `InlineTableDict` sentinel with dynamic multiple inheritance, which TypeScript cannot express. A class was rejected, since an inline table has to pass `isTable()` and remain a plain object like any other dict. The fix tags the plain object with `const INLINE_TABLE = Symbol('toml.inline_table')` and tests the tag with `isInlineTable()`. It is logged as amendment A1 in `examples/run1-toml/RULEBOOK.md` of anthropics/code-migration-kit-with-claude-code.